An amateur soccer league's stats assistant answers most questions quickly, but a few each weekend take far longer than the rest. The developer's first idea is to send every slow request twice.

For slow outliers on the Claude API, the cause has to be found before a fix is chosen. If the slow tasks are doing long work, limits and signals fit. If the same kind of task simply varies, hedged requests fit: a second attempt is sent when a task reaches a deadline. If tasks stall, the levers are retry settings, rate-limit headroom and moving compaction off the user's path.

Two of these have a price. A stop that fires costs an answer, so a coach asking a long season-comparison question could get nothing. A hedge adds a second attempt's cost for each task that reaches the deadline.